**Q: Zoom Contact Center voice call logs, admin level. Which classic scope?**

Use `contact_center_voice_call:read:admin`. In the classic OAuth scopes reference of the Zoom plugin for Claude (anthropics/knowledge-work-plugins), this scope is described as "view voice call information", and it has exactly one associated API: List voice call logs. A scope here is a named permission that a Zoom app requests. The reference files it under the ContactCenter heading. A neighboring scope, `contact_center_voice_call:master`, lists the same List voice call logs API but is described as viewing a sub account's voice call information.